**Plugins under `~/.claude/skills/`**

`~/.claude/skills/` is your own skills directory, and a Claude Code plugin saved there is exempt from the rules aimed at repository plugins. The workspace trust check doesn't apply to it. Neither do the component limits for project-scope plugins, which are per-server MCP approval like a project `.mcp.json`, skipping of servers declared as `.mcpb` or `.dxt` bundles or from outside the plugin directory, and no background monitors. An administrator's managed settings can still block plugins in this directory.